A marina's berth-booking system has two code paths for the harbormaster's Slack login, one for first-time storage and one for renewal. The developer wants a single field type for the token's expiry that both paths can share.

`java.time.OffsetDateTime` serves both. In the Anthropic Java SDK's beta API for Claude Managed Agents, an MCP OAuth credential stored in a vault (a credential container for sessions) takes its expiry through `expiresAt`. The create builder and the update builder each receive an `OffsetDateTime`, parsed from a timestamp string:

```java
import java.time.OffsetDateTime;

// On BetaManagedAgentsMcpOAuthCreateParams.builder()
.expiresAt(OffsetDateTime.parse("2026-04-15T00:00:00Z"))

// On BetaManagedAgentsMcpOAuthUpdateParams.builder()
.expiresAt(OffsetDateTime.parse("2026-05-15T00:00:00Z"))
```

In both builders `expiresAt` sits beside `accessToken`, so a renewal sends the new token with its new expiry. The marina's code can parse the timestamp once and pass the object to whichever builder it is using.